**Q: I keep getting "Here's the JSON you requested" in front of my JSON. What did Anthropic suggest for that, both through the API and in a chat window?**

Anthropic's November 10, 2025 article "Best practices for prompt engineering for 2026" showed prefilling, meaning starting the response for the model. In its API example, the messages list ended with an assistant message holding an opening brace:

```
messages=[
    {"role": "user", "content": "Extract the name and price from this product description into JSON."},
    {"role": "assistant", "content": "{"}
]
```

The article said the AI would continue from that brace, outputting only valid JSON. For chat interfaces, it said you can approximate prefilling by being very explicit: "Output only valid JSON with no preamble. Begin your response with an opening brace."